**I set `strict: true` on my tools, so every call Claude attempts shows up in the response, right? I expected more calls than I got, and there was no error.**

That assumption doesn't hold. In the Claude API, strict tool use (`strict: true` on a tool definition) makes tool inputs follow your JSON Schema, and the guarantee covers responses whose stop reason is `tool_use`. An attempted call can still miss its schema, or it can name a client tool that your request doesn't contain. On models later than Claude 5.5, the response may then carry fewer tool calls than you were expecting, and no error tells you so. Have your agent work from the `tool_use` blocks it actually receives, without assuming a particular count.